Uncapped renewal pricing is something a team wants to know about while it can still cancel, because that is the time to get leverage. Contracts in that position are called out among the recommended actions in the output of renewal-tracker, a skill in the commercial-legal plugin of Anthropic's claude-for-legal repository. The same list says who should be pinged about each contract, drawing on the business owner stored in its register entry.